# Briefing: A Minimum Bar for a Zoom Video SDK MVP

**The document.** The "Video SDK 5-Minute Preflight Runbook" lives at `skills/video-sdk/RUNBOOK.md` inside the partner-built Zoom plugin in Anthropic's `knowledge-work-plugins` GitHub repository. It is intended for use ahead of deep debugging, as a fast way to catch the most common failures in Zoom Video SDK apps.

**Its standing.** The runbook is recommended but optional. It calls itself an operational convention and not a required skill file, and it notes that `SKILL.md` is the agent-skill standard entrypoint.

**What an MVP needs.** For a minimum viable product on the Video SDK, the runbook sets three requirements: a Video SDK JWT (the token generated on the server), a call to `client.join(topic, ...)`, and the media stream lifecycle, which obtains the stream after the join and then starts audio or video.

**What cannot be assumed.** The runbook tells developers not to count on remote video rendering by itself. Participant video calls for an event-driven attach/detach flow. That flow should handle users as they join and leave, and it should handle changes in peer video state.

**How to test it quickly.** The runbook lists four quick probes:

- The signature endpoint gives back a valid JWT payload.
- Two users can both join on the same `topic`.
- The start calls for audio and video return success.
- Nothing in the browser logs shows mixed-content or CORS blocking.